**Q: Our repo's `.mcp.json` defines a server that happens to share its name with one of our claude.ai connectors. I figured both would load. Only the connector seems active.**

Matching names are the problem. In a Claude Code self-hosted session (public beta on Team and Enterprise plans) that received a claude.ai connector, an MCP server with an identical name isn't connected, whether it comes from a repository's `.mcp.json` or from the runner host's `.claude.json`. Connectors are the MCP servers configured on claude.ai that Anthropic's control plane delivers to interactively created sessions when connector delivery is enabled.

If you want the connector and your own server side by side, rename your server so the two no longer collide.